Adding a plugin or repository to a Bundle fails in the Claude Tag API when the organization uses customer-managed encryption keys (CMEK). So does adding or updating a credential or a domain entry. The step to take is to ask the Anthropic account team which changes the organization can make. In this beta API for Claude Enterprise organizations only, the refusal has status `400` and carries the code `cmek_operation_unsupported`.